**Q: I just got added as a reviewer on anthropics/terraform-provider-anthropic. When I spot a breaking change, what does my comment need to say?**

The repository's REVIEW.md, under the heading "What to write", asks every breaking-change finding to name three things. The first is the resource type and attribute path that the change affects. The second is the class of break, meaning one of the categories the file describes, such as a configuration that is no longer valid, the same configuration planning differently, or existing state that no longer reads or reads as something else. The third is what an existing user sees, described in Terraform's terms. A breaking change there means anything that makes existing configurations, recorded state or an apply work worse with the head's provider than with the base's.